At a community radio station, the weekly schedule is assembled in a playout program made of buttons, menus and coloured time slots. A volunteer recorded a macro of fixed clicks to fill it in, and the macro lands on the wrong slot whenever a window opens in a different place.

Computer use, one of the Anthropic-provided tools on the Claude API, is meant for tasks in which Claude has to interact with a GUI, a web app or another visual interface. Claude sees the screen by taking screenshots and acts on it by issuing mouse and keyboard commands. For the station, Claude looks at the schedule window, clicks the slot it needs and types the show's title.

The environment can be self-hosted, with the developer running it, or hosted by Anthropic.